**Q: Self-hosted Claude Code runner, config mounted from Kubernetes. Any upgrade hazards in 2.1.339?**

Yes, including one marked as breaking. Claude Code 2.1.339 changed how the self-hosted runner reads config that is mounted read-only from a Kubernetes ConfigMap or Secret. Review that config's settings, rules, hooks and `env` before you update.

Kubernetes-mounted config has two further requirements in this release. Hook scripts need this mode:

```yaml
defaultMode: 0755
```

In addition, if you have a step that links or copies the config into sessions, that step should add only the files that are absent.